**Two deletions, two verdicts**

Whether removing seemingly unreachable code was acceptable depended on whether the code was truly dead. In the TypeScript migration of toml 0.10.2, one deletion did harm: the `TomlArraySeparatorEncoder` flatten loop serves subclasses, and without it behavior allowed in Python is lost, so the rulebook-guided port that kept it was right. The other did none: the `u`-prefix strip could never run, which made either choice defensible and showed the S0 rule against deletion to be too blunt. This split ruling, covering rows 10 and 9, comes from the run1-toml difference report in Anthropic's code-migration-kit-with-claude-code.